**Design note: what counts as one case in an eval of a conversational Claude app**

An eval case is the complete input for one run of the application. For many Claude apps it is a single prompt string, but a request often carries more than text. Before defining the case format, ask what one request into the flow contains:

- attached files or images, such as a PDF
- user metadata or a profile
- summarized memory of prior conversations
- a conversation prefix, meaning the earlier turns that lead up to the request
- a path to a docker image or a workspace in which an agent runs

No fixed schema should be forced on these. The requirement is that each case supplies everything the app's entry point actually consumes, where the entry point is the function, endpoint or script that produces the output being measured.

Multi-turn inputs raise a second design question, which is the unit of grading. There are three candidates: the final response alone, every assistant turn judged independently, or the trajectory as a whole.

Independent turn grading has a known weakness. Suppose a support assistant misidentifies the customer's product in its first reply and then gives clear, well-organized setup steps for that wrong product in its third. Seen in isolation, the third turn looks fine and is scored as good, although it follows from the earlier error and the conversation has failed.

For that reason the default is to grade the outcome of the conversation. Per-turn grading is used only when the person who owns the eval explicitly wants it.